Every few months a sports-streaming company adopts another Claude product, and each time someone asks the developer of its prompt-review service whether a new connector is needed. This month it's Claude in Chrome.

With Inference hooks, the answer is no. A Claude Enterprise organization has one hook, which sends governed prompts to its AI security server for an allow or deny verdict, and that hook governs conversations across all of the organization's Claude products. They include, but aren't limited to, claude.ai, Cowork, Claude Code, Claude for Microsoft 365, Claude Tag and Claude in Chrome. It applies on the web, in the desktop and mobile apps, in the CLI and in Slack.

File checks, which are in beta, reach less far. They cover only some uploads on claude.ai and miss some of the ways content reaches Claude, so the developer describes file coverage separately.